**`stop_reason` values `'tool_use'` and `'end_turn'`**

`stop_reason` is a field of the Claude Messages API response, and it differed between two `claude-haiku-5-5` responses in the Claude Cookbook "Tool choice" notebook (published May 15, 2024). When the model asked to call a tool, the value was `'tool_use'`, and the content held a `ToolUseBlock` with type `'tool_use'`, an id, the tool's name and its input:

```python
ToolUseBlock(id='toolu_01...', input={'num1': 4, 'num2': 2}, name='calculator', type='tool_use')
```

When the model replied with text and requested no tool, the value was `'end_turn'`.